**How an MCP tunnel knows which internal server to reach**

To expose an internal server through an MCP tunnel in Claude Enterprise, you pair a short label with an address such as `http://10.0.12.7:9000`. That address carries a scheme, a host, and a port, and nothing follows the port, because paths aren't allowed. Labels are limited to digits, hyphens, and lowercase letters. An address that begins with `https://` needs one more proxy setting: either `include_system_cas` or a `ca_file` that you mount. This pairing of label and address is called a route. A tunnel stack deployed with Docker Compose requires one or more of them.